**Our order history sits in a warehouse and some event data is in CSV files. How would Claude get that into Faraday for us?**

With the Faraday connector, Claude ingests customer, order and event data by setting up two kinds of Faraday objects. The first is a Connection, which links Faraday to where the data lives: a warehouse, cloud storage, a SaaS source or a hosted CSV. The second is a Dataset, which maps the columns of that data into per-person Traits and into event Streams. In your case, the warehouse and the hosted CSVs are both supported Connection types, and Datasets would map their columns into Traits and Streams.